Tracing a `model_binding_mismatch` leads to routing code, not to code that handles history. This preserved-thinking result on the Claude API means the receiving model cannot read the conversation's earlier thinking blocks. Two places are worth searching: logic that chooses the model ID per turn, and fallback or router code. The finding should be reported as reasoning lost by routing, since no edit to the conversation history is involved.